**Three permission options for an agent's tools in Terraform**

Three nested attributes describe a tool permission policy when the Anthropic Terraform provider (public beta) reads a Claude Managed Agents agent: `always_allow`, `always_ask` and `auto`. Each is read-only and typed as Attributes, yet no fields are listed inside any of them. The identical trio appears for custom tools, for items of an MCP toolset's `configs` list and for an MCP toolset's default configuration. In the `anthropic_beta_agent` data source, those are the following `permission_policy` attributes:

```
tools.custom.permission_policy
tools.mcp_toolset.configs.permission_policy
tools.mcp_toolset.default_config.permission_policy
```